A video-rendering server built by Tomás returns a linked resource that reports job status, and clients subscribe to it for updates. Each host application that connects has to learn that this resource is meant for the application, and that it isn't content for the model.

The Model Context Protocol (MCP) proposal SEP-1686, created 2025-10-20, offered the task primitive for this problem. A task lets a client check a long-running request's status and fetch its result by task ID. The proposal described it as a standardized, protocol-level mechanism with consistent semantics, usable by any client without knowledge of server-specific conventions.

Tomás wasn't forced to migrate: the proposal left resource-based tracking possible for servers that prefer it or already use it. SEP-1686 records the experimental `2025-11-25` feature, so he should check the current MCP specification before adopting tasks.